A support engineer on a Mac runs the Claude Code CLI in iTerm2, inside tmux. He wants to move Claude's output into a ticket, but `/copy` isn't putting anything on his clipboard, so he has been selecting text with the mouse.

The `/copy` command can write to the system clipboard once iTerm2 allows applications to do so. Running this in Claude Code turns the permission on:

```
/terminal-setup
```

In iTerm2, the command enables "Applications in terminal may access clipboard", found under Settings → General → Selection. It detects iTerm2 even when run from inside tmux, so he doesn't need to leave his session to run it for this purpose.

One step remains: he must restart iTerm2 for the change to take effect. After the restart, `/copy` can write to his system clipboard.